Librarians using a catalogue-merging tool like to read what the agent intends to do before it touches any records. When the tool ran on the Claude Agent SDK, plan mode supplied that step. Now the tool is moving to Claude Managed Agents (beta), where plan mode is one of the SDK features that become the client's job.

The replacement is two sessions. The first is planning-only and produces the plan. The second runs it. A session is created with `client.beta.sessions.create()` in the Python SDK:

```python
planning_session = client.beta.sessions.create(
    agent={"type": "agent", "id": agent.id, "version": agent.version},
    environment_id=environment.id,
)
```

The client reads the plan from the first session's `agent.message` events and shows it to the librarian. It then creates the second session the same way and sends the plan in a `user.message` event. The agent and environment are created once and reused across sessions.